**Questions a new engineer asks about Claude Fable 5.1**

*I used Claude Fable 5.1 on claude.ai. Can I read the instructions it runs under there?*

Yes. The Claude Platform release notes publish the system prompt that Claude Fable 5.1 uses on claude.ai and in the Claude apps. The address is https://platform.claude.com/docs/en/release-notes/system-prompts/claude-fable-5-1.

*Is the system card the same thing as the system prompt?*

No, although the names look alike. The system card reports safety evaluations and deployment decisions. For this model it covers Claude Fable 5.1 and Claude Mythos 5.1 together, and it is hosted on Anthropic's main site at https://www.anthropic.com/claude-fable-5-1-mythos-5-1-system-card.

*What is Claude Mythos 5.1?*

It is a model with the same capabilities, specifications and pricing as Claude Fable 5.1, offered only to organizations verified through Anthropic's verification programs, such as the Cyber Verification Program. An organization requests access by applying to the program that covers its use case or by contacting its Anthropic, AWS or Google Cloud account team.

*Someone called Claude Fable 5.1 "legacy". Can I still call it?*

You can. Its status is Active (legacy): it was released on September 1, 2026, it remains available under the Claude API model ID `claude-fable-5-1`, and it will be retired no sooner than September 1, 2027. Anthropic suggests considering a migration to Claude Fable 5.2, the current Fable model.

*Where do I check the same thing for the other Claude models we use?*

Open "Model deprecations" at https://platform.claude.com/docs/en/about-claude/model-deprecations. Every Claude model appears there with its lifecycle status and retirement commitment.